The Foundry client was added to the Anthropic C# SDK in version 10.1.0, released on 2025-11-18, and it was the only feature listed for that release. Version 12.0.0 (2025-12-10) repeated the Foundry client in its feature list. A later release, version 12.2.0 (2026-01-14), extended the Foundry client with support for `WithRawResponse`.